A file that Claude sends to a connector (an MCP server) leaves extra detail in the Compliance API activity feed. The `claude_file_exported` record with `export_destination` equal to "connector" tells you which connector the file went to, how many bytes it had, and whether the destination acknowledged getting all of it. Those three facts live in `mcp_server_id` (a tagged ID like "mcpsrv_01Ab..."), `size_bytes` and `destination_confirmed` respectively.